**Our agent runs for hours. Shouldn't we use the 1-hour prompt cache to be safe?**

*It's an agent loop on the Claude API, each turn takes maybe 30 seconds, and the whole job lasts all afternoon. A 5-minute cache seems far too short.*

The length of the job doesn't matter; the spacing of the requests does. When requests that share a cached prefix start less than 5 minutes apart, each one refreshes the 5-minute entry, and it stays warm indefinitely. That covers continuous traffic and agent loops like yours, whose turns generate in well under 5 minutes.

For this pattern the default 5-minute TTL (time to live) is strictly cheaper. Switching to the 1-hour TTL gains you nothing and raises the write price from 1.25× to 2× base input price.